The estate-and-tax-brief skill in Anthropic's Claude for Financial Advisors plugin performs exactly one kind of write: creating follow-up tasks in the CRM that the advisor has approved. It makes no account writes. Claude is instructed never to retitle an account and never to change a beneficiary designation. Any fix to a problem the brief uncovers happens through the advisor's normal custodian/CRM workflow.